**Q: Claude told me in Slack that my repository "isn't configured." Our admin says it's fixed now. Do I just reply in the same thread and try again?**

Start a fresh thread instead. When Claude Tag says a repository isn't configured, it means the repository wasn't granted for that Slack channel, and an admin can verify GitHub access to sort it out. Once the grant has changed, open a new thread and name the repository in the very first message, for example:

```text
@Claude in acme/data-pipeline, did the export retry behavior change recently?
```

Naming it matters because a session begins with no repositories checked out and clones one when the request names it.